**Doing a security review of a colleague's Claude text editor tool handler. What should be on my checklist?**

Begin from the fact that the tool has access to the local filesystem of the application that runs it, which makes proper security measures the implementer's job. For `str_replace_based_edit_tool` on the Claude API, look for four:

- **Path validation:** the `path` in each call is checked to prevent directory traversal, meaning a path that climbs out of the intended directory.
- **Backups:** a copy is created before changes are made.
- **Graceful error handling:** a failure such as a missing file goes back to Claude as a `tool_result` with an error message and `"is_error": true`.
- **Permissions checks:** these are implemented in the handler.

Also confirm that all inputs are validated and that each replacement matches exactly one location.